When she first opened the updated Claude Desktop on her Mac, Priya, a high school teacher, checked the box in a setup prompt without thinking much about it. Now a small text box for Claude appears whenever she double-taps Option, and she would prefer that it didn't while she projects her screen in class. She assumes the choice was permanent.

The prompt turned on a shortcut for quick entry, the macOS feature of Claude Desktop that opens Claude from any app. Quick entry shortcuts can be disabled at any time after they have been enabled. Priya opens Claude Desktop and goes to **Settings > Desktop app**. If her app shows the older Settings layout, the path is **Settings > System**, under **This computer**. There she can turn off the quick access shortcut, the voice shortcut, or both.